A graduate student has a busy month ahead: a brief slot at a lab retreat, a request for a written description from her committee, and a conference where people will ask what she does over coffee. She wants versions of her project suited to each. Skill 8 (Integration and Synthesis) of the scientific-problem-selection skill, in the Bio-Research plugin from anthropics/knowledge-work-plugins, prescribes three communication formats in its Phase 3. The first is a presentation of 3 slides lasting 5 minutes. The second is a 1-page written summary. The third is a 1-minute elevator pitch. Each has its own prescribed structure, and all three later appear in the Communication Plan of the integrated project document. They serve one of Skill 8's key principles: being able to pitch the project clearly to anyone.